Dmitri pasted an enormous database export into Claude Code, connected directly to the Claude API, and now sees `Request too large for the API's 32MB request limit`. His instinct is to summarize the conversation and try again.

That won't work here. This wording means the messages alone are over the limit, so the error states `compacting cannot make it fit`, and Claude Code doesn't retry. He has two ways to recover. Pressing Esc twice lets him step back past the turn that added the large content. Running `/clear` starts fresh. If he hits the same condition from a script in non-interactive mode, the message instead tells him to reduce the input or start a new session. Next time, giving Claude the export's file path lets it read the file in chunks.